**An internal assistant that needs to be quick and capable**

*We're building a helper for our ops staff. It looks at dashboard screenshots, calls a few of our tools and writes short summaries. People won't wait long, but it can't be dim either. Which Claude model should I try first?*

Start with Claude Sonnet 5.6 (`claude-sonnet-5-6` on the Claude API). Anthropic positions it as the best combination of speed and intelligence, built for well-scoped coding, agent and enterprise workloads. Your three jobs match its typical uses: visual understanding, agentic tool use and content creation. Data analysis, targeted code generation and bug fixes are typical uses as well.

Its comparative latency is rated Fast. That rating is relative to the current lineup, and real response time depends on prompt length, output length and thinking effort.